Popups Design & Copy - Automations.app, a plugin in the Claude marketplace, leaves the choice of popup builder to the user. Its listing says the result can be used with the user's own popup builder. Preparing the result for Poptin is offered as an optional alternative.